# `target_id` in Claude Tag Detach Bundle

`target_id` is the last path parameter of Detach Bundle (`DELETE /v1/organizations/claude_tag/bundles/{bundle_id}/targets/{target_id}`), a beta Claude Tag endpoint of the Claude API. It is a string containing the Bundle Target's identifier, which starts with `btgt_`. Although the endpoint detaches a Bundle from a Slack channel or Slack workspace, `target_id` is never the identifier of that channel or workspace.